A consultant preparing a review for a small lender has a client's questions on his desk. How long could the lender last under stress? How heavily does it lean on a few funding sources? What happens to its cash within a single day? He wants to check whether one Claude skill has functions for these topics.

The `pyvar-liquidity-risk` skill, included in the Pyvar Liquidity Risk plugin, runs pyvar's 40 liquidity-risk functions on the live pyvar.com API. According to its Claude marketplace listing, these include LCR and NSFR (the liquidity coverage and net stable funding ratios), HQLA classification (HQLA meaning high-quality liquid assets), cash-flow ladders, stress scenarios, survival horizon, intraday liquidity and funding concentration.

His first question lines up with survival horizon and stress scenarios, his second with funding concentration, and his third with intraday liquidity. He can add the plugin with the listing's Add to Claude button.